What signal should release real traffic? A developer at a paper mill is writing the go-live gate for an internal shift-handover summarizer and has used a fixed timer that starts when the settings are saved.

On Claude Platform on AWS, a workspace with Enterprise Frontier Safeguards (EFS, in beta) needs a different starting point. Watch the bucket selected under **Sealed Safety Data storage** for the first new object under `slab/` or `safeguards-data/slab/`, then wait 10 more minutes. Before that, send only test requests with no sensitive data. Sealed Safety Data (encrypted prompts, responses and model reasoning) might go to Anthropic-managed storage until the bucket selection takes effect.

If another workspace already sends data to the same bucket, new objects don't prove that this change took effect. Ask your Anthropic account team before sending real traffic.